An architecture studio wants an assistant that reads a long building brief, studies floor-plan images and returns a lengthy, machine-readable room schedule. The developer is checking whether Claude Opus 4.8 meets that list.

The Models API record for `claude-opus-4-8` answers each point. `max_input_tokens`, the context window, is 1,000,000 tokens, and `max_tokens`, the maximum output, is 128,000. Image input and structured outputs are both marked supported. Effort is supported, with levels that include `low` and `max`. Thinking has one exception: Claude Opus 4.8 supports the `adaptive` type but not the `enabled` type, so the assistant should be planned around adaptive thinking.

The developer can confirm the live values with the Python SDK:

```python
m = client.models.retrieve("claude-opus-4-8")
print(m.max_input_tokens, m.max_tokens)
if caps := m.capabilities:
    print(caps.thinking.types.adaptive.supported)
```